**Two ways to use the `/keys` endpoint in a transparency log verifier**

The `/keys` endpoint, in full `GET /v1/compliance/transparency_log/keys`, can be called on every verification run of the Access Transparency transparency log (beta, Compliance API). The alternative is to hold the key set locally. A verifier on the second plan has one trigger for calling the endpoint again: a checkpoint signature whose `key_hash`, the 4-byte selector at the start of the decoded signature value, is absent from the keys it holds.